An identifier such as `invite_015gWxCN9Hfg2QhZwTK7Mdeu`, which starts with `invite_`, is the `id` of the organization invite in a Claude API example response. The same object is labeled with `"type": "invite"` at its top level. Both values belong to the example `OrganizationInvite` object returned by the Get Invite endpoint, `GET /v1/organizations/invites/{invite_id}`.